**Q: How do I start an IP clause review in the ip-legal plugin? Must the contract be a local file?**

A local file is only one option. The `ip-clause-review` skill in the ip-legal plugin of anthropics/claude-for-legal is invoked as `/ip-legal:ip-clause-review`, and its argument can be a file path, a Google Drive link or pasted text. The skill's own examples are:

```
/ip-legal:ip-clause-review ~/Documents/vendor-sow.pdf
/ip-legal:ip-clause-review https://docs.google.com/document/d/...
/ip-legal:ip-clause-review
```

The first points to a PDF on disk and the second to a Google document. The third supplies no agreement at all, and in that case the skill instructs Claude to ask for one.